The Authority and Decision Rights table is part of each Model Context Protocol (MCP) working group's charter. It records the decisions the group takes at each level. The table is approved together with the charter, and it is changed through the process for amending a group's charter: a Lead, a Facilitator or a Core Maintainer proposes the change, Core Maintainers approve it, and it is recorded in the charter's Changelog.